While tidying her team's shared `.claude/settings.json`, a tech lead named Fatima finds a key she doesn't recognize, `feedbackDrafts`, added long ago by a colleague who has since moved on. She wonders which value it should have and whether new hires need it in their own configuration.

They don't. The `feedbackDrafts` setting was removed from Claude Code on December 7, 2026, together with Claude-drafted feedback, the feature it belonged to. There is no longer a value to choose, so Fatima can leave it out of the template she hands to new teammates. It should not be confused with `feedbackSurveyRate`, a different Claude Code setting that remains available and sets the probability that the session quality survey appears.